**The three boundaries of a Claude Managed Agents deployment**

Claude Managed Agents, which is in beta, has settings that limit what an agent can reach and do. Three of the most important concern where the agent's tools run, which hosts it can contact, and where its secrets can travel.

The first is the sandbox, the place where the agent's tools run. A cloud sandbox is the recommended choice. A self-hosted sandbox is the exception, meant for cases where tools must run on infrastructure that you control.

The second is the network. A cloud environment has a `networking.type` setting, and the secure value is `limited`. With that value you list only the hosts that the agent needs. These network settings apply to cloud environments, so a team with a self-hosted sandbox sets equivalent limits in its own firewall.

The third is credentials, which belong in vaults. Each environment variable credential carries two settings worth tightening:

- `injection_location` should be set to request headers only. The Java and PHP SDKs spell it `injectionLocation`, and the C# and Go SDKs spell it `InjectionLocation`.
- `networking` should be `limited`, listing only the hosts that the key is for. In C# and Go the name is `Networking`.

Notice that `networking` appears at two levels. The environment's list covers hosts that the agent needs, while the credential's list covers hosts that this one key is meant for.

One more credential sits outside the agent: the one your application uses to call the Claude API. Where you can, authenticate with a Workload Identity Federation rule that is enabled in a single workspace. Where you cannot, use an API key scoped to one workspace.